Using Claude Code without GitHub is possible in three ways. A local session needs no GitHub, and the same holds for a local session with Remote Control, which lets you chat from claude.ai or the mobile app. The third way runs on a cloud VM and applies when this terminal command bundles your local repo:

```bash
claude --cloud
```

Outside that bundling case, GitHub is required for a Claude Code cloud session on a GitHub repository.